After renaming a server entry, a developer at a farm-management company notices that the agent definition mentions it in two places, and only one was updated. The agent needs both the company's irrigation tools, served over MCP, and the built-in agent tools.

Claude Managed Agents connects the two places by name. An agent that declares a server in `mcp_servers` also lists an `mcp_toolset` entry in `tools`, whose `mcp_server_name` matches the server's `name`. That entry can share the list with the `agent_toolset_20260401` toolset. In Python:

```python
agent = client.beta.agents.create(
    name="MCP Agent",
    model="claude-opus-5-6",
    mcp_servers=[
        {"type": "url", "name": "my-tools", "url": "https://my-mcp-server.example.com/sse"},
    ],
    tools=[
        {
            "type": "agent_toolset_20260401",
            "default_config": {"enabled": True, "permission_policy": {"type": "auto"}},
            "configs": [
                {"name": "web_fetch", "enabled": False},
                {"name": "web_search", "enabled": False},
            ],
        },
        {"type": "mcp_toolset", "mcp_server_name": "my-tools"},
    ],
)
```

The string `"my-tools"` appears twice, so a rename has to change both. Under the `auto` policy shown, a call can pause for approval.